# Where a worker's files belong, and what stays off its machine

A worker for a self-hosted Claude Managed Agents server runs the agent's built-in tools, so the layout of its machine matters. The output of `cma-server-admin bootstrap`, the command that creates an environment and its key, warns that the agent gets an unrestricted shell that runs as you and can reach anything you can.

**Off the machine.** The server API key stays away from machines that run workers. Workers run in a container or VM that holds nothing you need to protect.

**On the machine.** For a local experiment, run the three `export` lines from bootstrap in a new shell without `ANTHROPIC_API_KEY`, and then run these commands in place of the one that bootstrap prints:

```bash
mkdir -p "$HOME/cma-workspace" "$HOME/.config/cma"
cat > "$HOME/.config/cma/worker.inputrc" <<'EOF'
$include /etc/inputrc
set disable-completion on
EOF
histchars= HISTFILE=/dev/null INPUTRC="$HOME/.config/cma/worker.inputrc" \
  ant beta:worker poll --workdir "$HOME/cma-workspace"
```

| Path | Role |
| --- | --- |
| `$HOME/cma-workspace` | The working directory. You create it, because the worker doesn't. |
| `$HOME/.config/cma/worker.inputrc` | Turns off completion, so tab characters in the agent's commands survive. It sits outside the working directory, where the agent's file tools could rewrite it. |
| `/dev/null` | The value of `HISTFILE`, so the `bash` tool's shell neither reads nor writes a history file. |

The remaining setting, `histchars=`, names no file. It keeps the shell from treating `!` as a reference to its command history.

One process here runs the tools of every session and holds the environment key, so this worker serves the experiment and nothing else.